A freelance developer is letting Claude guide her through a sandbox setup on her laptop. She wants to know whether her key will show up in the terminal output and whether software will be installed without her say.

The `openshell-sandbox` skill, the walkthrough for using NVIDIA OpenShell as a self-hosted sandbox for Claude Managed Agents, sets two ground rules on these points. It tells Claude never to print the environment key or a session token, and to ask the user to paste the key into `.env` themselves. So she mints the key in the Console and pastes it into `.env` by hand.

The skill also tells Claude to ask before installing anything. The reason is that the OpenShell installer adds a system package and starts a service, so the install step waits for her agreement.